Claude Opus 4.1 and Claude Opus 4 are retired Claude models that remain on certain cloud platforms. Claude Opus 4.1 is retired everywhere except Claude Models on Google Cloud (Google managed) and Bedrock. Claude Opus 4 has a single exception, Claude Models on Google Cloud (Google managed). The two share the same specifications: a 200K-token context window, a 32K-token max output, and a base price of $15 input and $75 output per MTok, where MTok means million tokens.